**Web page artifacts in Claude: a known keyboard limitation**

A web page artifact is an artifact that Claude wrote as a web page. It has a known limitation for keyboard users: if the page has no links or buttons, Tab skips it and the arrow keys don't scroll it. Normally, Tab moves through the buttons in the artifact panel's header and then into the artifact. Anthropic asks people to report keyboard or screen reader problems through its support.